# Decision guide: plugin skill, plain prompt or custom skill in Claude Cowork

The Human Resources plugin for Claude Cowork handles people operations: recruiting, onboarding, performance reviews, compensation analysis and policy guidance. Among its skills are `/performance-review` and `/people-report`. Which route fits depends on what you need and on what is available to you.

**You need a review for a person who reports to you.** Start with `/performance-review`. This skill structures a review with a self-assessment, a manager template and calibration prep, and it comes already arranged to collect a report's work for the period and draft the review against your framework.

**You need numbers about a group.** Choose `/people-report`, which generates headcount, attrition, diversity or org health reports.

**Your admin manages plugins and Human Resources isn't available yet.** Skip the plugin. It is optional for drafting performance reviews, and a plain prompt typed into Cowork does the job. Ask for a review of each engineer on your team list, in your framework, with evidence linked for every claim and no rating written.

**The result is close, but it doesn't reflect your practices.** A plugin skill is a starting point. You can customize it with your own practices and expertise, or you can save the work you have just done as a skill of your own. One prompt covers both options:

```text
Make what we've done in this task so far into a skill, or edit the /performance-review skill with my feedback.
```

The conversation takes a few minutes, and from then on the skill runs with your standards.